**Q: I run a scrum team and saw that League dropped two-week sprints after adopting Claude. What did it replace them with?**

Micro-sprints took their place. As Anthropic's case study on League describes them, a micro-sprint is a pod of three or four people who scope, build and land production-ready code behind a feature flag in a single sitting. Dan Galperin, League's CTO and co-founder, put a number on the compression: "What we would have called two weeks of scope, we now practice doing in three hours." For larger builds, League's engineers turn to Swarm, an internal tool that orchestrates Claude agents overnight.